**Q: We have a CLAUDE.md and a growing pile of skills. Is our Claude Agent SDK agent carrying all of that text in context from the start?**

Only part of it. The three sources behave differently:

- The system prompt is present in every request as a small fixed cost.
- CLAUDE.md files load at session start via `settingSources`. Their content is in every request, but it is prompt-cached, which reduces cost and latency.
- Skill descriptions also load at session start via setting sources, but they are short summaries. A skill's full content loads only when that skill is invoked.

So an unused skill costs you its short description, while the content of CLAUDE.md travels with each request.